# Support ticket: "Can I have Claude install a package first?"

**Customer wrote:**

We send Excel workbooks and WebP screenshots to `claude-opus-5-6` with the Claude API's code execution tool, version `code_execution_20250825`. Our prompt begins by telling Claude to download a helper library. Is that the right setup step, and do we need to install Python too?

**Support replied:**

Please remove that instruction. The sandboxed container where the tool runs has no internet access, so nothing can be downloaded at runtime. Claude can use only the libraries that are already installed.

Python itself needs no setup, because it ships in the container. The model uses it through the two capabilities that come with the tool:

1. *File operations* create, view and edit files. Claude writes its Python code into a file with this sub-tool.
2. *Bash commands* run shell commands. Claude launches the script with one of these.

Both are available as soon as the tool is in the request, and a single request can combine them however the task requires.

On formats, both of yours are covered. The Python environment can process these types, among others, after you upload them through the Files API:

- CSV, JSON and XML
- Excel, as .xlsx or .xls
- Images in JPEG, PNG, GIF or WebP
- Text files such as .txt, .md and .py

**Customer followed up:**

Claude wrote a useful cleanup script yesterday. Why couldn't it find the script in today's request?

**Support replied:**

Today's request ran in a different container. Each request gets a new one unless you pass back the container ID from an earlier response. That ID is the `id` field of the `container` object at the top level of the response, so store it whenever a later request should work in the same container.